A flashcard app is about to onboard an entire school district overnight. The infrastructure engineer, used to raising ceilings through AWS quota tools, plans to file an increase there and flip on full traffic at once.

For Claude Platform on AWS, Anthropic manages rate limits directly, so AWS quota systems are the wrong place to look. Limits come in usage tiers, which are fixed steps. Each tier bundles rate limits with a monthly spend cap, and a higher tier lifts the two together. Increases are requested through **Request higher limits** on the Claude Console **Rate limits** page.

The overnight jump raises a second issue. Ramp limits also apply to Claude Platform on AWS, and they cap how fast an organization's token usage on a model can grow, so the launch plan needs to account for them.